"Claude in Microsoft Foundry: Tool Integrations in Practice," an on-demand webinar about Claude in Microsoft Foundry hosted on Azure, includes a build of one agent that combines several tool integrations. The agent uses tool search to pick the right tool, searches the web, and pulls in a document. It also calls an external tool through the MCP connector and returns a result shaped with structured outputs. This build is one of three items that the webinar lists under "What you'll learn."